**Nobody is complaining, so can it wait until Monday?**

Keepers at a zoo are still getting feeding schedules from Claude after an edit to the Claude Enterprise MCP tunnel on Kubernetes. The pod list, however, shows a mix: old pods still present, and new pods that never turned Ready.

```bash
kubectl -n mcp-tunnel get pods -l app.kubernetes.io/component=gateway
```

That rollout has stalled, and the lack of complaints is misleading. For a tunnel pod, Ready means connected to Anthropic, so the new pods aren't connected. Service is coming from the leftover old pods, and those serve only until they restart. Correct whatever stalled the rollout immediately.

The change counts as complete when two things are true together: no old pod is left, and each new pod is Ready. Use your own install name in the command if it isn't `mcp-tunnel`.